The "no silent supplement" rule in diligence-issue-extraction, a skill of Anthropic's corporate-legal plugin (claude-for-legal repository), applies when the configured legal research tool returns few or no results for a legal basis a finding needs. Claude is told to report what was found and stop, not to fill the gap from web search or model knowledge without asking. It offers four options: broaden the query, try a different research tool, search the web with results tagged `[web search — verify]`, or flag as unverified and stop. A lawyer decides whether to accept lower-confidence sources.